**Q: Statistical geneticist, reviewing PSEN1 for early onset Alzheimer's. Will Claude's Open Targets connector get me down to studies and variants, or does it stop at gene-level scores?**

It can reach the study and variant level. To browse genome-wide association studies (GWAS), ask Claude something like:

```
Do you have any GWAS evidence for PSEN1? What studies are there?
```

Through the connector, the Open Targets Platform can provide a list of studies and credible sets that contain PSEN1. The result can include variant-level information, study metadata and links to the original publications. You can then query those studies and credible sets further, which suits a review of the most likely causal variants, the populations studied and how findings compare across studies.